**First time using the Compliance API Activity Feed. How do I control how many records come back per call? One for testing, lots for export.**

Use the `limit` query parameter. With no `limit`, a response is capped at 100 activities, and the highest value you can set is 5,000. For a quick test, ask for a single record:

```bash
curl --fail-with-body -sS \
  "https://api.anthropic.com/v1/compliance/activities?limit=1" \
  -H "x-api-key: $ANTHROPIC_COMPLIANCE_ACCESS_KEY" \
  -H "anthropic-version: 2026-10-21"
```

For the export, raise it as far as `limit=5000`. The number is a ceiling, so a page may hold fewer activities even when more exist. Keep paging until `has_more` is `false`.